Update User, the Claude API's beta endpoint at `POST /v1/organizations/users/{user_id}`, can be called with curl. The command below sets the member identified by `$USER_ID` to the `user` role, authenticating with `$ANTHROPIC_API_KEY` as a bearer token and sending a JSON body.

```bash
curl https://api.anthropic.com/v1/organizations/users/$USER_ID \
    -H 'Content-Type: application/json' \
    -H 'anthropic-version: 2026-10-21' \
    -H "Authorization: Bearer $ANTHROPIC_API_KEY" \
    -d '{
          "role": "user"
        }'
```